**Fable or Mythos for a GUI agent on Claude Platform on AWS?**

*We're choosing between the two families and our account is on Claude Platform on AWS.*

Of those two, only Claude Fable is an option there. Claude Platform on AWS lists no Claude Mythos model for the computer use tool. The models it does list as available (not beta) through the Messages API are Claude Fable 5.2, 5.1 and 5; Claude Opus 5.6, 5.5, 5 and 4.8; Claude Sonnet 5.6, 5.5 and 5; and Claude Haiku 5.5.

If Mythos matters and you want to stay on AWS, Amazon Bedrock lists Claude Mythos 5.1 and 5 for computer use, and Amazon Bedrock (bedrock-runtime) lists Claude Mythos 5.2 and 5.1.